So that a Gusto user keeps the final say over payroll, approved inputs are written with `update_payroll` while `run_payroll` is never invoked, leaving a staged run for the owner to submit. There is a condition: a roster and a schedule must really have come back. A connection that reports employees yet supplies none causes the `payroll-prep` skill to abandon staging, and the owner is told plainly that the result is a run sheet. These rules govern plan-payroll in Anthropic's Small Business plugin.